**Q: What knobs does `BetaClearToolUses20250919Edit` have, and where does the object live in a request?**

This context editing class in the Claude API C# SDK has three settings, `Trigger`, `Keep` and `ClearAtLeast`, and all three are optional. Each takes its own type: `BetaInputTokensTrigger`, `BetaToolUsesKeep` and `BetaInputTokensClearAtLeast`. The edit is an item in the `Edits` list of a `BetaContextManagementConfig`, and that config is assigned to `ContextManagement`. Context editing is beta, so the request goes through `client.Beta.Messages.*` with types from `Anthropic.Models.Beta.Messages` and the flag shown here:

```csharp
Betas = ["context-management-2025-06-27"],
ContextManagement = new BetaContextManagementConfig
{
    Edits = [new BetaClearToolUses20250919Edit
    {
        Trigger = new BetaInputTokensTrigger(30000),
        Keep = new BetaToolUsesKeep(3),
        ClearAtLeast = new BetaInputTokensClearAtLeast(5000)
    }]
},
```